**Questions and answers on the format of Code w/ Claude 2026 Tokyo**

*Which languages were used at the event?*

English was the primary language for sessions at Code w/ Claude 2026 Tokyo. Some sessions were given in Japanese, and the agenda marked them. "The last mile is the spec", a Founder stage talk by Hitoshi Tsuyuki and Sumiki Hori of Tsukumo Labs Inc., was one of those listed as presented in Japanese.

*Was interpretation offered?*

Yes. Live simultaneous interpretation was available in both directions throughout the event. Office hours were held in English.

*What kinds of sessions appeared on the agenda?*

The agenda that included the "Tool, skill, or subagent?" workshop labeled its sessions as Founder stage, Builder stage or Workshop. Demos and office hours ran all day alongside them.

*Did demos and office hours need a reservation?*

The two worked differently. Attendees could drop by for a demo between sessions, whereas office hours required signing up in advance.

*In what time zone were the times listed?*

All times were given in Japan Standard Time (JST).

*Is anything available after the event?*

Keynotes, demos, and conversations with the teams behind Claude were recorded at Code w/ Claude 2026 Tokyo, and they are available to replay.